**Q: How does the S&P Global earnings preview skill look up what analysts expect for the coming quarter?**

In Phase 4, the `earnings-preview-single` skill from the partner-built S&P Global plugin in Anthropic's `anthropics/financial-services` repository has Claude run this query through the Kensho Grounding `search` tool, with the company's ticker filled in:

```
[TICKER] earnings estimates consensus EPS revenue upcoming quarter
```

From the results, Claude records three things: consensus EPS (earnings per share), consensus revenue, and the direction of estimate revisions over the last 90 days. The findings are appended straight away to `/tmp/earnings-preview/kensho-findings.txt`, each with its source URL, before the next search runs.